# Troubleshooting: 503 `chat_delete_remote_sessions_unconfirmed` from the Claude API's Delete chat endpoint

**Symptom.** A call to the compliance endpoint `DELETE /v1/compliance/apps/chats/{claude_chat_id}` returns HTTP 503 with the error code `chat_delete_remote_sessions_unconfirmed` instead of a 200.

**Cause.** Before it deletes a chat, the Delete chat endpoint deletes that chat's remote sessions. This error means that the removal of those remote sessions could not be confirmed.

**State of the chat.** The chat is left unchanged. Do not record it as deleted on the basis of this response.

**Fix.** Send the same request again. Retrying is allowed after this error, since the failed attempt did not modify the chat. With the chat ID in `CLAUDE_CHAT_ID` and the compliance API key in `ANTHROPIC_COMPLIANCE_API_KEY`, the curl command is:

```bash
curl https://api.anthropic.com/v1/compliance/apps/chats/$CLAUDE_CHAT_ID \
    -X DELETE \
    -H 'anthropic-version: 2026-10-21' \
    -H "Authorization: Bearer $ANTHROPIC_COMPLIANCE_API_KEY"
```

The key travels in the `Authorization` header as a Bearer token.

**How to tell that the retry worked.** Success is a 200 response, which for the chat `claude_chat_abc123` reads:

```json
{"claude_chat_id": "claude_chat_abc123", "id": "claude_chat_abc123", "type": "claude_chat_deleted"}
```

**Warning.** A retry that succeeds is final. The endpoint permanently removes the chat and all messages and files associated with it, and this destructive operation cannot be undone. Use the pause after the 503 to confirm that the ID in the URL is the chat that you meant to delete.